**Q: Once the Server Card WG agrees on a change to the MCP spec, is it final?**

Agreement inside the MCP Server Card Working Group is the first step, and more approval is needed for any change to the Model Context Protocol specification. An additive spec change needs WG consensus and then Core Maintainer approval. A breaking or fundamental spec change follows the same path of WG consensus and Core Maintainer approval, and it needs wider review on top of that. The group also cannot enlarge its own remit: any scope expansion requires approval from the Core Maintainers.